A travel-booking assistant recovers from crashes by replaying its log of past client events into a fresh conversation. The log includes approvals, results from the app's own flight-lookup tool, and one stop request. Creating the new session fails.

The cause lies in how Claude Managed Agents treats `initial_events`, the array of events supplied when a session is created. The three tool-result kinds, `user.tool_confirmation`, `user.tool_result` and `user.custom_tool_result`, are rejected there because no agent turn exists yet for them to answer. `user.interrupt` is rejected too, since there is no turn to stop.

Only `user.message` and `user.define_outcome` are accepted at creation, so the replay code has to filter out the other types. A single failing event rejects the whole request and no session is created. Earlier flight results that still matter can be restated as text inside a `user.message`.